# Troubleshooting Claude Data Access and Shared Dashboards

Claude Data builds dashboards and other formats from connected data. These entries cover access questions that come up in organizations.

**A colleague opens my shared dashboard, and it isn't using my data connection.**
That is the normal behavior without live sharing. A shared dashboard loads its data through the connections of each person who views it, not through the creator's. To let people in your organization see results from your connections, turn on live sharing, which is in beta: open the artifact's **Sources** menu and choose "Your access" beside every MCP connector (a connection between Claude and a data source). Look over the dashboard's contents first. Live sharing uses your access to the source, so whoever you share the dashboard with sees those results even with no access of their own. On Enterprise plans this beta is off by default, while on Team plans it is on by default.

**Members of our organization can't use Claude Data.**
On Team and Enterprise plans, an Owner or Primary Owner should check the setting. It is under **Templates** in Organization settings > Artifacts (claude.ai/admin-settings/artifacts). Claude Data is on by default for Team plans. For Enterprise plans it turns on by default on November 20, 2026, unless an owner has already saved a setting.

**One group in our Enterprise organization has Claude Data and another doesn't.**
Custom roles are a possible cause. Owners on Enterprise plans can use custom roles to make Claude Data available only to specific groups. Ask an owner whether such a limit is in place and which groups it includes.